**A pipeline job with nobody to answer questions**

Fatima runs the build infrastructure for a web team. She wants a CI job in which Claude Code reads the repository and runs the tests, with anything needing sign-off refused, since no person is watching.

The `dontAsk` permission mode suits locked-down CI. It runs file reads inside the working directories and pre-approved tools, and denies calls that would otherwise prompt, though an installed mod can still approve some of those calls. She lists the pre-approved tools with `--allowedTools`:

```bash
claude -p "run the test suite" --permission-mode dontAsk --allowedTools "Bash(npm test)" "Read"
```

The job needs no isolation beyond what her CI runner provides. One limit matters if her team also uses cloud sessions: they ignore `dontAsk` when it comes from a settings file.